For the Claude API to run a server tool that it deferred behind your client tool calls, the next request must still describe everything that the turn depends on. If the response came with a `container`, return its ID. If the pending call is an `mcp_tool_use` block, resend the `mcp_servers` used earlier. In every case the deferred tool needs its definition, and omitting it triggers a 400 `invalid_request_error`; the web search wording is ``but no `web_search` tool was provided``, and other server tools have other names there. Sending the same `tools` array as before avoids that error.